Fatima is a data engineer whose company runs Claude Code on Bedrock. While a helper agent works through a migration, the short status note about its progress takes longer to arrive than she expects, and she asks whether the session has stalled.

Claude Code 2.1.318 changed subagent progress summaries, the notes she is watching. On Bedrock, Vertex or Foundry, or with telemetry off, a summary can now wait up to 5 minutes for the subagent's pending response. This happens on a cold prompt cache. Fatima's setup meets the provider condition, so if the cache was cold, a delay of up to 5 minutes before a summary fits the changed behavior.